Switching Claude models for latency is a migration, even at the testing stage. Before a candidate is timed, that model's breaking changes should be applied in a test runner or behind a flag, so that it runs the way it would ship. This preparation is lighter than a full migration. The full process is reserved for the model that the Claude API application finally moves to.